A pest-control advice service wraps each Claude API call in a retry that fires only on error status codes. Some customer questions come back without an answer, yet the retry never runs.

Claude Fable 5.2 runs safety classifiers, and a declined request isn't an HTTP error. It returns HTTP 200 with `stop_reason: "refusal"` and a `stop_details` object that names the policy area that fired. The service should check `stop_reason` on every successful response and read `stop_details` when the value is `"refusal"`.

Refusals also affect capacity and cost. A refusal that arrives before any output counts against rate limits whether or not it is billed. Whether it is billed depends on its refusal category, so the developer shouldn't assume that such requests are all free or all charged.